**Q: Lost or stale test CA files in sandbox-runtime's tls-terminate fixtures. How do I recreate them?**

Run the command that originally produced them. The README for the tlsTerminate test fixture CA (the test-only certificate authority in `test/fixtures/tls-terminate/` of anthropics/sandbox-runtime) says to regenerate with the same command if the files are ever lost or need rotating:

```sh
openssl req -x509 -newkey rsa:2048 -nodes -sha256 \
  -keyout ca.key -out ca.crt -days 36500 \
  -subj '/CN=srt-test-ca DO NOT TRUST/O=sandbox-runtime test fixture' \
  -addext 'basicConstraints=critical,CA:TRUE' \
  -addext 'keyUsage=critical,keyCertSign,cRLSign' \
  -addext 'subjectKeyIdentifier=hash'
```

It writes the key to `ca.key` and the self-signed certificate to `ca.crt`, with `-days 36500`. The `-subj` value labels the certificate "DO NOT TRUST", in line with the rule that this CA stays inside the test suite and must never be trusted by anything.